Step 10 of the `rfq-to-quote` skill in Anthropic's Claude for Manufacturing plugin applies the hours ladder, a ranked order of evidence for machine time, to each operation through the `quote-build` skill. The order is routing first, then recorded actuals, then geometry-derived hours, then first principles. Where two of these exist, the variance between them is shown. Setup and run are kept apart, and the step adds capability flags and a load check by work center.